**Auto-compaction for model IDs that Claude Code doesn't recognize**

For an unfamiliar model ID, such as an alias defined on an LLM gateway, Claude Code assumes a context window and compacts the conversation at that size. There are two ways to change this. `CLAUDE_CODE_MAX_CONTEXT_TOKENS` can fix the window that Claude Code assumes. Or the proactive auto-compaction can be skipped for unrecognized IDs by giving `CLAUDE_CODE_DISABLE_UNKNOWN_MODEL_WINDOW_ENFORCEMENT` the value `1`, an option present from Claude Code v2.1.223.

```json
{
  "env": {
    "CLAUDE_CODE_DISABLE_UNKNOWN_MODEL_WINDOW_ENFORCEMENT": "1"
  }
}
```